**First time touching this: where in `compose.config.yaml` do I put the egress settings for self-hosted Claude Managed Agents?**

Nowhere. Don't add an `egress` section there. To enable the egress gateway, the proxy between sandboxes and the internet, edit `.env` in the directory that holds `docker-compose.yml`:

```bash
echo 'CMA_EGRESS__ALLOWED_HOSTNAMES=api.github.com' >> .env
echo 'COMPOSE_FILE=docker-compose.yml:docker-compose.egress.yml' >> .env
docker compose up --build -d
```

The first line lists the hosts that the gateway connects to, separated by commas. The second loads the gateway's Compose file, which sets the server's other `egress` settings.

If you use another Compose file, include it in the `COMPOSE_FILE` line. Also unset any `COMPOSE_FILE` variable in your shell, since it overrides the value in `.env`.